**Q: In the Research Desk web console, the Anthropic key stays on the server and never goes to the browser, correct? And does it have to be a plain API key?**

Correct: the browser never handles a key. In the Research Desk, the Claude Managed Agents workshop app in anthropics/cwc-workshops, the long-lived server holds the credential and orchestrates the agent sessions.

A plain API key is one of four options. The server resolves its credential from any of these:

- `ANTHROPIC_API_KEY`
- `ANTHROPIC_AUTH_TOKEN`, for `sk-ant-oat0…` bearer tokens
- Workload Identity Federation environment variables
- an Anthropic CLI profile

The workshop's quickstart uses the first one, set in `.env.local`.